An aquarium hobbyist chatbot on `claude-opus-5-6` has a hand-written router that scans each message for links and decides whether to download anything. The router keeps growing special cases.

With the web fetch tool added to the Claude Messages API request, the model makes that decision itself, based on whether the request points at a specific page or document. A URL in the conversation, or in a previous tool result, leads to a fetch: "Summarize this article: `<url>`" retrieves the page. A general-knowledge or open-ended question that references no particular page gets a direct answer with no fetch, as with "What are best practices for REST API design?" For this bot, a pasted care guide link is retrieved, while "How often should I change tank water?" is answered directly.

```json
{"type": "web_fetch_20250910", "name": "web_fetch"}
```